To sign a handshake on a Zoom RTMS signaling or media WebSocket, a developer joins three values with commas, in the order client ID, ID value (the meeting UUID or the session ID), stream ID. That string is passed through SHA-256 HMAC using the client secret as the key and output as hexadecimal text. This hex digest is the RTMS handshake signature, as the Zoom plugin in anthropics/knowledge-work-plugins documents it.

```javascript
const message = `${clientId},${idValue},${streamId}`;
const signature = crypto.createHmac('sha256', clientSecret).update(message).digest('hex');
```